Through the Eulerian Marketing Platform MCP, a Claude marketplace integration tied to a Eulerian Technologies account, Claude can explore Eulerian's data-mining exports. The listing names four kinds of export: sales, shopping carts, outbound clicks and search engine data. Its tool list includes these data-mining tools:

```
mcp_analytics_datamining_sales
mcp_analytics_datamining_shopping_carts
mcp_analytics_datamining_outbound_clicks
mcp_analytics_datamining_internal_searchengine_request
```